`from(...)`, the static method on `com.anthropic.core.JsonValue` in the Anthropic Java SDK for the Claude API, is the most straightforward way to make a JSON value. Primitives map directly, a `List` becomes a JSON array, and a `Map` becomes a JSON object. Lists and maps can be nested arbitrarily.

```java
JsonValue.from(null);
JsonValue.from(true);
JsonValue.from(42);
JsonValue.from("Hello World!");
JsonValue.from(List.of("Hello", "World"));   // ["Hello", "World"]
JsonValue.from(Map.of("a", 1, "b", 2));      // { "a": 1, "b": 2 }
JsonValue.from(Map.of("a", List.of(1, 2), "b", List.of(3, 4)));
// { "a": [1, 2], "b": [3, 4] }
```